**Turning clinical notes into structured evidence for prior authorization**

Before a request can be compared with coverage criteria, the provider's clinical notes have to be sorted into usable pieces. Claude is instructed to pull out the chief complaint; the diagnoses and their severity; dated labs, imaging and exam findings; earlier therapies with their dates and outcomes; indicators of severity such as symptoms, functional limitations and progression; medical history and comorbidities; and the provider's own reasoning and justification. Those seven categories define Step 3, Extract Clinical Data, in the Intake & Assessment subskill of Anthropic's Prior Authorization Review skill, found in the anthropics/healthcare repository.